# Decision Guide: Accepting the Comprehensive Scan During `/start`

The `start` skill of Anthropic's productivity plugin builds a first memory of a user's workplace by decoding the shorthand in their task list. Once that decoding is finished, Claude offers an optional comprehensive scan of messages, emails and documents.

**What does accepting cost and gain?** The offer states that the scan takes longer but builds much richer context about the people, projects and terms in the user's work.

**What does the scan read?** It gathers data from whichever MCP sources are available:
- Chat: recent messages, channels and DMs
- Email: sent messages and recipients
- Documents: recent docs and collaborators
- Calendar: meetings and attendees

**How are the findings presented?** Claude groups them by confidence. Items marked "Ready to add" are high confidence, and Claude offers to add them directly. For items under "Needs clarification", Claude asks the user. Anything in "Low frequency / unclear" is noted for later.

**What if one of the sources is unavailable?** The skill's notes tell Claude to skip it and note the gap.

**What if the user declines?** The offer itself includes the alternative of keeping what has been gathered and adding context later. According to the skill's notes, memory grows organically through natural conversation after bootstrap. Two commands also remain available afterward: `/productivity:update` syncs tasks and checks memory, and `/productivity:update --comprehensive` performs a deep scan of all activity.

On either path, the notes call nicknames critical and instruct Claude always to capture how people are actually referred to.